The `type` value on a content block delta in the Claude API's beta Messages API shows which field to read. With `"text_delta"`, the field is the string `text` and the object is a `BetaTextDelta`. With `"input_json_delta"`, the field is the string `partial_json` on a `BetaInputJSONDelta`. With `"citations_delta"`, the field is `citation` and the object is a `BetaCitationsDelta`. All three are members of the union `BetaRawContentBlockDelta`.